`"is_error": true` paired with an error string in `content` is how a client tool's execution failure is reported on the Claude API. A network error while fetching weather data would be returned in a user message like this:

```json
{
  "role": "user",
  "content": [
    {
      "type": "tool_result",
      "tool_use_id": "toolu_01A09q90qw90lq917835lq9",
      "content": "ConnectionError: the weather service API is not available (HTTP 500)",
      "is_error": true
    }
  ]
}
```

From there, Claude can call the tool another time or explain to the user what happened.